An API key makes the IAM list for Claude Platform on AWS longer by one action, never shorter. Start from the permissions needed to sign requests with SigV4 (AWS Signature Version 4), keeping both STS actions, `sts:GetWebIdentityToken` and `sts:TagGetWebIdentityToken`. All of those still apply to a principal that sends a key. Then decide which principals should be allowed to use keys, and add one more action for each of them: `aws-external-anthropic:CallWithBearerToken`.